Moda, a design plugin in the Claude marketplace, is put to use in three steps. The user first connects Moda, then adds their brand, and then asks Claude to create designs. Its listing compresses the sequence into the words "Connect Moda, add your brand, and create," and follows them with the kinds of work available, such as presentations, ads, flyers, and landing pages.